**My plan was to script a copy of our skill folders onto every employee's machine, alongside their own skills in Claude Desktop on 3P. The folders vanish. What am I doing wrong?**

Claude Desktop on third-party (3P) maintains its own record of the skills that each user creates or uploads, and it removes any skill folder missing from that record. Folders copied in by your script were never recorded, so the app removes them. To deliver skills to users, put them in a plugin. You can then distribute that plugin through a plugin marketplace in git or over HTTPS, or, if you have no git server or file host, deploy it from a directory on each device.